Staging values ended up in production at a travel-booking company: the install that gives Claude access to the itinerary service points at the test connection. The developer wants to know which settings to change.

In a Claude Enterprise MCP tunnel install, the location depends on the deployment method:

| Install | Domain | ID | Where |
|---|---|---|---|
| Helm | `tunnel.domain` | `tunnel.id` | the values (`values.yaml`) |
| Docker Compose | `TUNNEL_DOMAIN` | `TUNNEL_ID` | the first host's `.env` |

An Owner reads the right values on the correct tunnel's page under **Organization settings > Tunnels** in claude.ai. The developer edits each wrong value and leaves the edit undeployed, because credentials for the correct tunnel may be needed first. With Argo CD, automated sync is turned off before editing, and `setup.skip` is recorded and set to `false`. On a research preview tunnel, these steps need release 3.0.0 or later.